Section 1, "Ecosystem", of the run1-toml Translation Rulebook in anthropics/code-migration-kit-with-claude-code sets three rules for the TypeScript port of toml 0.10.2. The port has zero runtime dependencies, matching the Python package, and uses only the Node standard library. It targets ES2022 modules with a strict tsconfig committed at the repo root. The type `any` is banned in favour of `unknown` plus narrowing, and each exception needs a `TODO(port):` justification on the same line.